New to the infrastructure team, Yuki wants to print each connected bucket's state from Terraform. She expected a single word to compare against and found a structured value instead.

In the `anthropic_beta_external_storages` data source of the Anthropic Terraform provider (public beta), the `status` attribute of an External Storage item is an object with four nested, read-only blocks: `active`, `available`, `draining` and `pending_configuration`. Code reaches each one by name under `status`. For an item `s`:

```hcl
s.status.active
s.status.available
s.status.draining
s.status.pending_configuration
```

The first three blocks each carry `healthy` and `last_checked_at`, which describe the bucket's latest recorded check, and `draining` also carries `removal_started`. The schema lists no attributes under `pending_configuration`. Yuki rewrites her output to read these blocks rather than compare `status` with a string.